A `send_to_user` call from a Claude Fable 5 agent carries the text to display as its tool input, in the `message` field. The application handles the call in two steps: it renders that input directly in its UI, then returns a simple acknowledgement as the tool result. Tool inputs are never summarized, so the user receives the content intact.